A team may want Claude Code's PR Steward agent to treat failing checks, review comments, or the base branch differently across a whole GitHub repository. Without other guidance, the agent begins from defaults, which are instructions given to Claude and therefore express its aims. Most of them can be changed for every contributor's pull requests in the repository by saving instructions in one file there, `.claude/skills/steward/SKILL.md`.